**sandbox-runtime and the Claude Security plugin**

sandbox-runtime (https://github.com/anthropic-experimental/sandbox-runtime) enforces filesystem and network restrictions at the OS level without a container. The Claude Security plugin's security policy suggests it for one situation: working with code that the user does not fully trust. In that case the policy says to sandbox the whole Claude Code session first. Instructions for running Claude Code inside the sandbox are in sandbox-runtime's own README.